Hobbyists spend whole evenings in a genealogy app, tracing one family with an agent. The developer currently draws a chat bubble for every agent event, so blank bubbles appear between the real replies.

Only some Claude Managed Agents events (beta, header `managed-agents-2026-04-01`) hold something to print. Three of them deserve different treatment:

- `agent.message` carries the agent's response content blocks. This is the one to render as a bubble.
- `agent.thinking` signals forward progress through extended thinking. It is a progress signal only and does not carry the thinking content, so it suits an activity indicator.
- `agent.thread_context_compacted` means the conversation history was compacted to fit the context window. A long research evening might show it as a small divider or write it to a log.

Switching on the event type before drawing removes the empty bubbles.